**The `storage` argument of MCP Python client credentials providers**

`storage` is an argument of `ClientCredentialsOAuthProvider` and `PrivateKeyJWTOAuthProvider` in the Model Context Protocol (MCP) Python SDK. It takes an object with four async methods: `get_tokens`, `set_tokens`, `get_client_info` and `set_client_info`. The values they handle are typed as `OAuthToken` and `OAuthClientInformationFull`, both from `mcp.shared.auth`. A self-written class like this one is passed as `storage=InMemoryTokenStorage()`:

```python
from mcp.shared.auth import OAuthClientInformationFull, OAuthToken


class InMemoryTokenStorage:
    def __init__(self) -> None:
        self.tokens: OAuthToken | None = None
        self.client_info: OAuthClientInformationFull | None = None

    async def get_tokens(self) -> OAuthToken | None:
        return self.tokens

    async def set_tokens(self, tokens: OAuthToken) -> None:
        self.tokens = tokens

    async def get_client_info(self) -> OAuthClientInformationFull | None:
        return self.client_info

    async def set_client_info(self, client_info: OAuthClientInformationFull) -> None:
        self.client_info = client_info
```